An integration already sending `anthropic-beta: mcp-tunnels-2026-05-19` and authorized with the `org:manage_tunnels` scope does not break immediately: during the migration window it can still fetch an MCP tunnel certificate by ID. The grace period is temporary, because the endpoint involved, the Claude Admin API's Get Tunnel Certificate, is deprecated and will be removed afterward. New integrations should use `/v1/tunnels` on the Claude API with `mcp-tunnels-2026-06-22` and `workspace:manage_tunnels`.